`AnthropicVertex` and `AnthropicGoogleCloud` are distinct clients in the Anthropic TypeScript SDK family, and each serves a different Google Cloud offering. `AnthropicVertex` is for Claude Models on Google Cloud (Google managed). `AnthropicGoogleCloud` is for Claude Models on Google Cloud (Anthropic managed) and is in beta. They are installed from separate npm packages:

```bash
# AnthropicVertex (Google managed)
npm install @anthropic-ai/vertex-sdk

# AnthropicGoogleCloud (Anthropic managed, beta)
npm install @anthropic-ai/google-cloud-sdk
```